While reviewing converted lab data, a data steward collects several questions: whether a value counts as raw or calculated, how a nested file becomes a table, and where the schema addresses are kept. The instrument-data-to-allotrope skill in Anthropic's bio-research plugin, which converts instrument files to Allotrope Simple Model (ASM) format, keeps such background in its `references/` folder:

- `supported_instruments.md` is the full instrument list with Vendor enums.
- `asm_schema_overview.md` is the ASM structure reference.
- `field_classification_guide.md` says where to put different field types.
- `flattening_guide.md` explains how flattening works.

Her raw-versus-calculated question goes to the field classification guide, and the table question goes to the flattening guide. The schema URLs are in `asm_schema_overview.md`; the skill uses them to validate output against Allotrope schemas with `jsonschema` when schemas are available:

```python
import jsonschema
# Schema URLs in references/asm_schema_overview.md
```